Eraser's listing in the Claude marketplace explains where work done through Claude ends up: "All changes are saved to your Eraser account and accessible from the app." By that statement, a diagram, document or file that a user generates, creates or updates from Claude is stored in the user's own Eraser account, and the user can reach it from the Eraser app.